A void call, in Claude Managed Agents (beta), is a call from a dynamic workflow run's thread that was still waiting on the client when the server archived the thread. The server archives each run thread no later than the end of its run, and it can do so as soon as the thread returns its result or the run finishes with it. If the thread is still running or waiting on the client at that moment, the server stops it first.